**Q: Walk me through pointing one Claude Platform workspace at our own AWS encryption key. It already shows Connected.**

What remains is attaching the customer-managed encryption key (CMEK) to the workspace. Decide carefully, since this can't be undone: the key can't be removed or replaced, and if it's deleted Anthropic can't recover the data it protects.

1. On the Data retention page of the Claude Console, pick the workspace in the dropdown menu at the top.
2. Choose the key under **Encryption key** and click **Save**.
3. Tick the checkbox stating that you've read the CMEK documentation, and click **Confirm**.

The message **Workspace settings updated.** confirms it. The workspace must retain data, and a new one is ideal because existing data stays under Anthropic's key.